**Can Claude show which part of my document an answer came from?**

*I'm building a help bot over our product manuals. Users keep asking "where does it say that?" Does the Claude API have something built in?*

Yes, the feature is called citations. You send your source documents with the request and turn citations on, and Claude grounds its answer in them. The response returns the exact passages that support each claim, so you can check an answer against the manual and display the source to the user who asked. Citations is a stable feature of the Claude API, and it accepts PDFs, plain text and custom content documents (documents made of content blocks that you define).